**Where a claude.ai import puts chats and projects**

The claude.ai import in Claude Desktop on third-party (3P), the mode that uses an organization's own inference provider, brings over both chats and projects. Imported chats appear in the sidebar, and each imported project appears on the **Projects** page. A project's custom instructions don't apply straight away: Claude Desktop shows them on the project's page, where the user reviews and accepts them before they take effect.